The maintainer of an open-source document Q&A library is adding attributed answers, so that each reply names the passage behind it. The library's README has a table of every Claude Platform feature it wraps, including a HIPAA column, and the new row is still blank.

Search result content blocks are the feature to wrap. The library sends each retrieved passage as a `search_result` block with the required `source`, `title` and `content` fields, and sets `citations.enabled` to `true`, since citations are disabled by default.

In the HIPAA column, the value is Eligible. That status is tied to one endpoint, `/v1/messages` with a `search_results` source, so the row should name it. Zero data retention is a separate column with the same endpoint: search results are eligible there too, but with restrictions that apply to Covered Models.